Generating a very long document with a Claude 4+ model takes no beta features in C#. Stream the response, keep using the types from `Anthropic.Models.Messages`, and call through `client.Messages`, with no switch to `client.Beta.Messages` and no `output-128k-*` header. Because these models support 128k output tokens natively, the one value to change in the Anthropic C# SDK request is the output cap:

```csharp
Model = "claude-opus-5-6",
MaxTokens = 128000,
```